A construction-software firm circulates one test-case template for all its Claude features, with columns for prompt and expected answer. It suits the glossary bot. It has no place for the blueprint PDF that the spec reader needs, or the environment that the coding agent works in.

Eval cases for a Claude app follow no fixed schema, so the template should not be forced on every flow. The only requirement is that each case carries everything consumed by the entry point, the function, endpoint or script that receives user input. Often a plain prompt string is enough, as with the glossary bot. A case can also be a prompt plus a PDF, a user profile, a conversation prefix, or a path to a docker image for an agentic environment. Each team finds out what its app consumes and shapes its cases accordingly.